**Cleanup undone by a newer version in the store**

An agent prunes a note it considers outdated from its memory directory. Before the next sync, a teammate updates that same note in the Claude Console. On a self-hosted environment for Claude Managed Agents (beta), with the store attached as `access: "read_write"`, your worker resolves this in the store's favor: the updated note lands in the sandbox again and the removal is dropped, even though the tool call succeeded. This outcome belongs to the conflict in which a memory changed in the store and was deleted in the sandbox.